**`./start.sh` and `./agents/setup.sh` in the Sentry triage quickstart**

In Anthropic's Sentry triage quickstart for Claude Managed Agents, `./start.sh` installs or updates the Sentry plugin for Claude Code and launches a guided setup. The second script takes the target org and project:

```bash
./agents/setup.sh --org <slug> --project <slug>
```

It writes those two non-secret slugs to `sentry-config.json`. It then runs `ant apply`, which creates the agent, environment and vault and records them in `claude-lock.json`. Finally it runs `oauth_setup.py`, which turns a browser grant into an `mcp_oauth` vault credential and probes that credential with `mcp-oauth-validate`.